A freight-routing company runs self-hosted Claude Managed Agents on Kubernetes in two environments. During a rollback, the platform engineer paused the deletion of idle sessions' files and noted the old limits. The running release is later than 0.17.x, no recent database restore applies, and needed files are copied.

The paused feature is idle cleanup, which deletes `/workspace` files after a set idle time. To turn it back on, set `dispatcher.retentionDays` to the values you wrote down, in the sandbox values files of the release that is running. Then apply them with the sandbox chart's `helm upgrade`, run from that release's archive:

```bash
helm upgrade cma kubernetes/chart --namespace cma -f cma-values.yaml --wait
```

The engineer runs this once per environment, substituting each one's Helm release name, namespace and sandbox values file. Sessions already past the limit can lose their files within minutes.